**Can I run a LinkedIn poll with the Automations.app plugin and report the votes as survey findings for my industry?**

The plugin can design the poll, but its poll skill is described as avoiding that second step. In the LinkedIn Posts Skills - Automations.app plugin on the Claude marketplace, `linkedin-neutral-poll-post` designs a neutral LinkedIn organic poll and the text that accompanies it, with the aim of exploring a professional question. The listing says the skill does this "without treating a convenience sample as representative research." A convenience sample consists of whoever happens to be easy to reach, such as the people who see a poll and choose to vote. Presenting those votes as findings for a whole industry would treat them as representative.